Connecting an identity provider's users and groups to Claude for Government takes a URL and a token, and the token appears a single time. For that reason a tenant administrator copies it while it is on screen and selects Done only afterward. Both values come from the web portal: switch to the tenant view, go to Identity and access, and open SCIM provisioning, where the SCIM base URL can be copied and Generate token creates the token. SCIM provisioning is also called directory sync.